**`subagentPromptCacheTtl` for in-process teammates**

The Claude Code setting `subagentPromptCacheTtl`, set to `1h`, keeps an in-process teammate's prompt cache for an hour. Without it, that cache holds for five minutes by default, including on a Claude subscription, because the teammate's requests fall outside the main conversation's cache TTL (time-to-live) bucket. The API bills 1-hour cache writes at a higher rate. In-process is one of the two display modes for teammates in agent teams, which are experimental and disabled by default.